The plugin pre-submission checklist for the Claude plugin directory covers only the automated checks that the developer portal runs: validation, which you start with the **Validate** button, and the scan, which runs after you submit. It helps you fix problems before submitting from the developer portal on claude.ai. It isn't the full set of rules, because every plugin in the directory also has to follow the Anthropic Software Directory Policy.